HTTP 400 is the Claude API's reply when someone tries to delete a workspace from a telemetry destination that has `workspaces.type` set to `all`. Such a destination keeps no workspace list, which leaves nothing for a removal to act on. Destinations using `include` or `exclude` do have a list, and those are the ones that the beta Remove a Telemetry Destination Workspace endpoint can edit.